A game studio's moderation agent is behaving badly on a player-reports tool, and the on-call developer reaches for the delete button on its stored login entry.

That entry is a `wag` credential in a vault, which workload authorization grants (beta) in self-hosted Claude Managed Agents use to get the agent an OAuth token. Deleting or archiving the credential or its vault does not cut the agent off from calling. Running sessions go on to call the MCP server with another credential or with none. Both the credential and the vault should stay in place.

Access is stopped elsewhere: remove the MCP server's entries and toolsets from the agent and each subagent that any of its versions lists, have the authorization server refuse them and revoke their tokens, restart the servers, and revoke any other vault credential for that MCP server where it was issued.